**A colleague handed me an `sk-ant-oat01-...` key from the Claude Console for our sandbox worker. We go through AWS today and may add Google Cloud. It should cover both, right?**

It covers neither. That value is an environment key, which authenticates a Claude Managed Agents (beta) self-hosted worker to its work queue when you use the Claude API. Environment keys generated in the Claude Console don't work on Claude Platform on AWS or on Claude Models on Google Cloud (Anthropic managed).

On those two platforms the worker presents the platform's own credentials. For Claude Platform on AWS, that means AWS IAM (SigV4) or an API key generated in the AWS Console. For Claude Models on Google Cloud (Anthropic managed), it means Google Cloud credentials, used by a worker that you write yourself.